**I'm the admin rolling out Claude for Outlook. What will people get, and is there anything I have to do first?**

There is one required step: before deployment, an admin must complete a one-time Microsoft Graph consent. Plan for it ahead of the rollout, since it has to come first.

Claude for Outlook is the Outlook add-in in Claude for M365, the set of Claude-powered add-ins for Microsoft 365 apps. Users get four kinds of help from it. Claude can triage their inbox, draft replies in their own voice, summarize email threads, and find meeting times.